**Briefing for a marketing team lead: the Adspirer Marketing Analytics plugin**

**What it is.** Adspirer Marketing Analytics is a Claude marketplace plugin that supplies marketing and advertising analytics through an Analytics MCP (Model Context Protocol) server hosted by Adspirer.

**Who makes it.** Adspirer is the developer. The plugin carries the marketplace's "Verified" tier, which marks plugins from developers whose identity has been verified by Anthropic. It is filed under Marketing, APIs and Websites.

**What it does to accounts.** The analytics are read-only. According to the plugin's listing, it never changes the user's accounts.

**How accounts get connected.** The `/setup` command links ad platforms, Google Analytics 4 (GA4), Search Console and Tag Manager to the plugin. A team member running it picks what to report on and receives an initial read-only look.

**How to see the current state.** Running `/status` answers two questions. The first is which ad accounts, GA4 properties, Search Console sites and Tag Manager containers are connected. The second is how much of the plan's usage remains.

**How larger analyses are handled.** For work that takes several steps, the plugin includes an agent named `adspirer-analytics-agent`. It draws on the plugin's Analytics skills to coordinate marketing-analytics reporting, attribution and funnel diagnosis across both ad platforms and web analytics, and its analysis is also read-only.